A bakery owner has read about a dozen ways to write better requests to an AI model and cannot tell which one her supplier emails need. Anthropic's guide "Best practices for prompt engineering for 2026," dated November 10, 2025, says not every prompt needs every technique and offers five questions:

1. Is the request clear and explicit? If not, work on clarity first.
2. Is the task simple? Use only the core techniques: be specific, be clear, provide context.
3. Does it require specific formatting? Use examples or prefilling, which controls how the response starts.
4. Is it complex? Consider prompt chaining, which splits the work into sequential prompts.
5. Does it need reasoning? Use extended thinking, Claude's feature that automates structured reasoning, if available, or chain of thought, which asks for step-by-step thinking.

A short supplier email is simple, so once her request is clear, the core techniques are enough.